Ten rejected outputs, read over coffee, changed the plan for a courier company's address-parsing eval. The parser uses the Claude API, and three of the ten "wrong" results were fine: the grader had objected to "St" for "Street" and to different capitalisation. The full run was due that afternoon.

Reading a handful of outputs that the grader marked wrong is a spot-check of the failures, and its tolerance is roughly one in ten. Three grader errors in ten is past that line, so the grader gets fixed before any full pass. Otherwise the eval partly measures which prompt variant happens to match the grader's blind spots.

For an exact-match grader like this one, normalise both the expected and the actual address, or accept a small set of equivalent forms. Then start the full pass.